**I'm an illustrator and pretty new to all this. If I register a drawing through spArxx.io with Claude, what do I actually get back at the end?**

You get a timestamp. spArxx.io, a blockchain timestamping connector in the Claude marketplace, describes that timestamp as "your independently verifiable record of having registered it first." The company presents itself as a tool for human creators to register and protect what they brought into existence, so an illustrator registering a drawing fits the use it describes. According to spArxx.io, the drawing file itself is not uploaded, watermarked or altered in the process, and the record is anchored to the Polygon blockchain.